# From redirect to stored record: the last stage of linking a customer

A redirect URI is a public address, and any browser can send a request to it. In Linked billing, the Claude Platform OAuth beta feature that lets your product charge Claude API requests to a customer's own Claude organization, `auth.claude.com` sends the customer's browser to this address once the customer approves your app. Your back end then works through four tasks in order: authenticate the callback, look for an error, trade the code, and persist the result.

Authentication rests on two parameters that answer different questions. The `state` parameter answers "is this the browser that started the approval?", and it must equal the value that your back end saved earlier. The `iss` parameter answers "did Claude send this?", and it must be exactly `https://identity.anthropic.com/users`. A missing or mismatched value in either one ends the process.

A genuine callback can still report failure. When it holds an `error` parameter where the code would be, no connection exists.

Otherwise the code is exchanged without delay, and the response has to be saved, because the OAuth tokens in it are delivered a single time. A back end that bills through its operator service account never uses those tokens for its requests. They are still worth keeping, since using a separate credential for each customer depends on them.

The response also contains `connection_id`. It belongs with the customer's record, so that your back end can later end the connection. Nothing in the response names the Claude organization that the customer picked on the approval page.

Endpoints, parameters and behavior can change during the beta.